**Hi! I just made my first group through the Claude API and the response has a field called `source_type` set to `"direct"`. I never sent that. Did I do something wrong?**

Nothing went wrong. Every RBAC Group that you create through the Claude API with `POST /v1/organizations/rbac_groups` gets the source type `"direct"`, and the response reports it like this:

```json
"source_type": "direct"
```

You don't choose this value. The request body of this beta endpoint has a single parameter, `name`, so the source type follows from the fact that the group was created via the API. The RBAC Groups API is open to Claude Enterprise organizations only.